**Confirming that a plugin joined a running TypeScript session**

Two signs show that adding a Claude Code plugin mid-session went wrong: the call rejects, or the plugin's path is missing from the session's plugin list afterward. With TypeScript Claude Agent SDK v0.3.301 or later, that list is `result.plugins`, returned by `reloadPlugins()` on the `Query` object from `query()`, named `q` here.

```typescript
const result = await q.reloadPlugins({
  addPlugins: [{ type: "local", path: "/home/user/plugins/another-plugin" }]
});

console.log(result.plugins.map((plugin) => plugin.path));
```

Seeing the added absolute path in the output means the plugin loaded.